**A reply to a colleague who asked whether minor updates are safe**

Hi Priya,

You asked if we can accept minor releases of the Anthropic Go SDK without looking at them. I'd give each one a build and a test run, for the following reason.

The package generally follows SemVer, the semantic versioning convention, and its maintainers take backward compatibility seriously. "Generally" leaves room for two kinds of backward-incompatible change in a minor version. One kind touches library internals that are technically public but aren't intended or documented for outside use. The other kind is a change not expected to affect the vast majority of users in practice.

The first kind is the one we control. If our code reaches into those internals, a minor release can break it, so it's worth searching our imports and calls for anything outside the documented surface. The package documentation is at `pkg.go.dev/github.com/anthropics/anthropic-sdk-go/v2`.

Major releases matter for a separate reason. Every request to the Claude API uses an API version, and the SDK sends requests with whichever API version was current when its major version came out. When we want a newer API version, the step is an upgrade to a newer major version of the SDK, which deserves its own planning.

If an update surprises us, the code is on GitHub in `github.com/anthropics/anthropic-sdk-go`. We can open an issue in that repository for a bug, a question or a suggestion.

Marco